The Agent Battle README, from Anthropic's workshop on Claude Managed Agents, frames the contest as one of efficiency: more diamonds per token in a 5-minute run. The Minecraft bot begins at y=-40 with an iron pickaxe and spare materials, and the README says Claude gets diamonds even when the `system` prompt is empty, because it knows Minecraft. It lists three faults of the default agent that a tuned `system` prompt fixes: chatting too much, polling state redundantly and not relocating after veins.